**Recognizing a successful organization lookup**

When the Claude API succeeds in reporting which organization an API key is associated with, the body it sends back is a small JSON object like this one:

```json
{"id": "12345678-1234-5678-1234-567812345678", "name": "Organization Name", "type": "organization"}
```

Its three keys give the organization's ID, its name and the object type. A body of this shape, delivered with HTTP status 200, is the success response of the Get Current Organization endpoint, called as `GET /v1/organizations/me`.